**The eight-step skill workflow in plugin-dev: a textbook overview**

In Claude Code plugins, a skill is a self-contained package that extends Claude's capabilities with specialized knowledge, workflows and tools. The skill-development skill, part of the plugin-dev plugin in anthropics/claude-plugins-official, organizes the making of a skill into eight ordered steps:

1. Understand use cases
2. Plan resources
3. Create structure
4. Write SKILL.md
5. Add resources
6. Validate
7. Test
8. Iterate

Step four receives the most detailed instructions, in three parts. SKILL.md opens with frontmatter whose description is written in the third person and includes trigger phrases. An example of that form reads:

```yaml
description: This skill should be used when the user asks to "create a hook", "add a PreToolUse hook", "validate tool use", or mentions hook events. Provides comprehensive hooks API guidance.
```

The body that follows is meant to be lean, between 1,500 and 2,000 words, and phrased as imperatives. The file must also reference its supporting files, since Claude otherwise does not know that they exist. Step five then creates the `references/`, `examples/` and `scripts/` content, adding each as the skill needs it.

The skill-development skill follows this pattern itself. Its SKILL.md points to a bundled file, `references/skill-creator-original.md`, where the original skill-creator content is kept in full for readers who want the complete skill-creator methodology.